Two things interrupt a translation agent working through a game publisher's string files. One file is briefly locked by another process. Another begins with a comment saying nobody should edit it. The developer wants Claude Fable 5.2 to get past the first and respect the second.

Anthropic's suggested "Finishing work" system prompt draws this line. Ordinary obstacles, such as errors, timeouts, locked files and failing tools, get diagnosed and worked through. Deliberate blockers are handled by this sentence:

```text
If someone clearly decided something is a hard blocker, such as a file marked not to be touched, access that was intentionally withheld, or a safety guardrail, leave it alone, say plainly what you found, and look for another safe way to finish the task.
```

Under that wording, the agent is told to wait and retry the locked file, and to report the marked file without editing it. The prompt is meant as a starting point, so the developer should adapt it to the translation workflow.